Steps copied from a standard Claude Managed Agents guide may fail on Amazon Bedrock (beta), and the reason is that those guides were written for the Claude API. One case: naming web search or web fetch in the agent toolset's `configs`, even to turn it off, returns a 400 error on Bedrock. A developer building on Bedrock should review what differs for Claude Managed Agents there first.